"Much of what a model needs to understand about a brand stays the same from one customer to the next, so why reason through it billions of times?" That question, from Netomi CEO Puneet Mehta, motivates doing much of the reasoning about a brand ahead of time and storing the conclusions in a structured graph that Netomi calls its digital world model. The technique is named primed reasoning, and Mehta lists it third among the technologies behind Netomi's Agentic Digital Experience (ADX) product.